During an outage review, an on-call engineer asks Hannah, "Can Claude reach Datadog from this channel?" Hannah starts tracing what was attached at the organization level, then the workspace, then the channel, and loses track.

The tracing is unnecessary. In Claude Tag, which is Claude working in a team's Slack channels, access comes from bundles (sets of connections, repositories and similar items) bound to the Slack root, a workspace or a channel. The Claude's access table on a channel's admin page has already combined all three levels. It shows every connection and repository the channel ends up with, each marked with its origin.

Hannah opens that channel's page and looks for Datadog in the table. One limit applies: the table describes the channel's shared work, so connectors that belong to an individual member won't appear in it.